**Q: I've written plenty of Zoom user OAuth code and I'm now building a Server-to-Server OAuth app. I figure `/v2/users/me/meetings` carries over unchanged?**

It does not. The `me` keyword, which stands in for `userId` or `accountId` in Zoom REST API paths, is not supported for Server-to-Server OAuth apps, and the Zoom Plugin's API Architecture reference says these apps must not use it. Put an actual `userId` or an email address in the path instead:

```bash
GET /v2/users/abc123def
GET /v2/users/john@example.com
GET /v2/users/john@example.com/meetings
```

This is the reverse of the rule for user-level OAuth apps, which must use `me`. Any path brought over from that code needs `me` replaced with the ID or email of the user in question.